A municipal transit app's maintainers have postponed changing models for months, assuming that a newer version means a bigger bill. Their nightly agent, which combs a large codebase for defects, still uses Claude Fable 5.1.

Upgrading to Claude Fable 5.2 is worth testing. On Anthropic's defect-search benchmark, run on Claude Managed Agents with each model working alone, Claude Fable 5.2 was both more accurate and cheaper than Claude Fable 5.1 at matching effort levels. Mean F1, the benchmark's accuracy score, rose 3.6 points at `low` for 32% less, 3.8 points at `medium` for 37% less, and 6.1 points at `high` for 21% less. At `high`, that meant 0.909 for $563 USD per run against 0.847 for $716 USD. The Claude Fable 5.2 runs came before its release.

The maintainers should hold effort constant, swap the model, and compare results on their own tasks before switching.